**Why Tab can pass over a Claude artifact and arrow keys won't scroll it**

You press Tab through the header of the artifact panel, focus never enters the content, and the arrow keys leave the page where it is. Check whether Claude wrote the artifact as a web page and whether that page contains any links or buttons. When it is a web page with neither, both symptoms are expected. This is the known keyboard limitation of web page artifacts.